**We run Claude through AWS and through Google Cloud. What permissions let us call the usage and cost analytics endpoints on each?**

The Usage and Cost Analytics API (beta) uses the cloud's own permissions on both platforms; Admin API keys don't work on either.

On Claude Platform on AWS, the calls are authorized by the IAM actions `ListAccountUsage` and `ListAccountCost`. Watch the scope: a request includes only the workspaces in the region of the endpoint you called, so workspaces in several regions need a query per region.

On Claude Models on Google Cloud (Anthropic managed), send requests to the organization-level base URL. The `usageAnalytics.list` permission covers `/v1/organizations/analytics/usage`, and `costAnalytics.list` covers `/v1/organizations/analytics/cost`.